An online language school builds on Claude Models on Google Cloud (Anthropic managed). Its lesson planner pulls a student's quiz scores and should think them over before fetching exercises. The developer wants a model that does this in the Messages API now and in Managed Agents later.

Interleaved thinking, reasoning between tool calls, is available in both products on this platform for the same models:

- Claude Fable 5.2, 5.1 and 5
- Claude Mythos 5.2, 5.1 and 5
- Claude Opus 5.6, 5.5, 5, 4.8, 4.7 and 4.6
- Claude Sonnet 5.6, 5.5, 5 and 4.6
- Claude Haiku 5.5

Any of these meets her requirement. Claude Opus 4.5 and Claude Haiku 4.5 would not, since their support is a Messages API beta that needs the deprecated extended thinking and the `interleaved-thinking-2025-05-14` header.